**A `tool.check` hook that refuses `git push` on `main`**

This JavaScript `tool.check` hook for a Claude Code mod checks Bash and Monitor calls:

```javascript
on('tool.check', { tool: ['Bash', 'Monitor'] }, async ($, e, next) => {
  const decided = await next(e)
  if (!e.input.command?.includes('git push')) return decided
  const branch = await $.process.run(['git', 'branch', '--show-current'])
  if (branch.stdout.trim() !== 'main') return decided
  return { decision: 'deny', reason: 'Push from a branch other than main' }
})
```

On `main` it denies `git push`, even when a rule allows that command. Other branches and other commands get the decision they would get without the mod. Since it matches only command text, treat it as a reminder for Claude. Blocking pushes to `main` for everyone takes branch protection on the Git host.